# Troubleshooting: a cloud or remote feature is missing in a HIPAA-configured organization

**Symptom.** A member of a Claude Enterprise organization can't start a session with `claude --cloud`, can't continue a local Claude Code session from a phone, or can't use Dispatch.

**Cause.** The organization has the HIPAA configuration applied. This setting brings local Claude Code and Cowork sessions under the Business Associate Agreement (BAA) with Anthropic, and while it is in place, features that run a session in the cloud or control one remotely are not available.

**Cloud sessions affected**

- Claude Code cloud sessions, whether launched from Claude Code on the web, Claude Desktop or `claude --cloud`
- Claude Code in the Claude mobile app
- Cowork in the cloud, started on the web or in the Claude mobile app
- Scheduled tasks that run in the cloud
- Self-hosted environments, which run cloud sessions on the organization's own infrastructure

**Remote features affected**

- Claude Code Remote Control, which continues a local session from a phone or browser
- Computer access, which lets cloud sessions and cloud scheduled tasks use a linked computer's files, apps and browser
- Dispatch, the Cowork agent that runs tasks in the background
- Session sharing links

**Repository services affected**

- Claude Code Review, which reviews GitHub pull requests
- Claude Security, the managed service that monitors repositories

**Resolution.** An Owner has no setting that turns these on while the configuration is applied. Their rating, Not available, differs from Not covered. A Not covered feature can be used, right away or after an Owner enables it, as long as protected health information (PHI) stays out. A Not available feature can't be used at all. Only features rated Covered may process PHI.